**Q: I assumed the lists in my managed Claude Code sandbox policy replace whatever developers configure. One of them has extra excluded commands, though. Is that a bug?**

No, that's expected. For six keys in the `sandbox` object, developers can add entries on top of your managed ones:

- `excludedCommands`
- `filesystem.allowWrite`
- `filesystem.ask`
- `network.allowUnixSockets`
- `network.allowMachLookup`
- `ignoreViolations`

Writable locations can grow in three more ways. `Edit` allow rules, the `permissions.additionalDirectories` setting and the `--add-dir` flag all let a developer add paths that sandboxed commands can write to. Note that a command matching an `excludedCommands` entry can run unsandboxed, reaching the same files, credentials and hosts as the developer.